Ingrid's Claude Code mod watches a firmware build in the background. She wants it to tell her how the build is going without Claude starting to reply each time.

Three mods API calls show text inside Claude Code without starting a turn:

- `$.ui.status(text)` puts one line under the prompt that stays until the mod changes it. It starts with `⚠` and the mod's name, as in `⚠ my-mod: checks: 3 passing`.
- `$.ui.toast(text)` shows a notification with the mod's name that disappears after a few seconds. It is a box at the top right in fullscreen rendering, and one line at the right under the prompt in the classic renderer.
- `$.ui.log(text)` adds a dim transcript line with the mod's name, as in `my-mod: build finished`. Claude doesn't read it.

In the VS Code extension, status lines and toasts show above the prompt box instead, and log lines show in the conversation.